**Formatting limits for a competitive landscape deck**

Fourteen points is the floor for body text, which runs 14-16pt, and it is also the size for table text and for gray sources and footnotes. Section headers are bold at 18-20pt and slide titles bold at 28-32pt, and matching elements match in size on every slide. The palette holds no more than 2-3 muted colors, namely navy, gray and a single accent, each meaning the same thing across the deck. In tables, text aligns left and numbers right under a light gray bold header row. These specifications belong to Anthropic's `competitive-analysis` skill in anthropics/financial-services.